**The HIPAA compliance card**

The **HIPAA compliance** card in the Claude Console doesn't always show up right away on Claude Models on Google Cloud (Anthropic managed). Once negotiated pricing with Anthropic takes effect, the card can need a day or longer to appear. If it remains absent, or if the organization falls short of the HIPAA readiness requirements (active negotiated pricing, no zero data retention arrangement, and the `roles/claude.admin` role), reach out to your Anthropic account representative or the [Anthropic sales team](https://claude.com/contact-sales).